Water damage or a lost line can leave a family recipe card with gaps in its ingredient list or instructions. Claude can fill them by looking up traditional recipes online and working from whatever is still visible on the card. To set this up, the user turns on Web Search and says explicitly that Claude should search online. Users of the new Claude experience will not find a toggle to turn on, because Claude runs a web search on its own when one is useful.